The `vertex` path of the Claude Office add-in's direct cloud setup has the add-in call Google Vertex AI directly, with no gateway in between. The `claude-for-msft-365-install` setup wizard provisions a Google OAuth client for it and confirms the GCP project ID and a region that has Claude model quota, typically `us-east5`. Four keys go into the add-in manifest:

```
gcp_project_id
gcp_region
google_client_id
google_client_secret
```